**Q: I removed a folder from `allowedWorkspaceFolders` on our bootstrap server and a user's session was interrupted before they restarted. Shouldn't it have waited?**

Not in Claude Desktop 20.12914.0 or later. Three folder changes from a bootstrap server (the endpoint that returns each user's configuration) start to apply before the restart, and they can interrupt running sessions:

- Removing a folder from `allowedWorkspaceFolders`
- Making a folder read-only
- Setting `allowedWorkspaceFolders` for the first time

The app still asks the user to restart, because running work can keep its access to folders until then. Don't treat the folder as fully closed off before that restart. On these versions, making a folder writable needs no restart unless the response also changes a setting that does.